To find what a numeric message type, event type or status code means in Zoom RTMS, a developer can look up the enums `RTMS_MESSAGE_TYPE`, `RTMS_EVENT_TYPE`, `RTMS_ZCC_VOICE_EVENT_TYPE` and `RTMS_STATUS_CODE`. All four appear in one document that describes itself as a complete reference for all RTMS enums and constants. That document is `data-types.md`, titled "RTMS Data Types", which ships with the RTMS skill of the partner-built Zoom plugin for Claude in the GitHub repository anthropics/knowledge-work-plugins.